**Q: I'm new to this. Do I have to copy our skills and plugins onto every laptop whenever we change one? We use Claude Desktop with our own cloud provider.**

No. In Claude Desktop on 3P (third-party provider), skills and plugins are distributed through your configuration, and the recommended method is a plugin marketplace. You host the marketplace in git or over HTTPS, then point the app to it with the `allowedPluginMarketplaces` setting. You can also set this in the Enterprise Admin Console.

With a marketplace in place, you roll out an update by changing one configuration value instead of pushing files to every device.